Only authorized unblinded personnel may reach a trial's randomization codes, which are kept sealed in secure storage. The assignment itself happens in a defined window, once the participant has consented and eligibility is confirmed but before any first dose, and the protocol identifies who carries it out, whether a pharmacy, a central randomization service or an independent statistician. These points for randomized studies appear in Section 6.4 of protocols drafted with Anthropic's clinical-trial-protocol skill (anthropics/healthcare repository).